Turning a sequence of stream events into one Claude message happens partly inside the `foreach` loop and partly after it. In the Anthropic PHP SDK, every event read from the stream is fed to an `Anthropic\Lib\Streaming\MessageAccumulator` object with `$accumulator->accumulate($event)`. Once the loop exits, the code asks whether the stream finished or was cut short, using `$accumulator->isComplete()`. The last step retrieves the assembled result through `$accumulator->message()`.